**Q: I'm fairly sure the TRES `amount` field isn't actually numeric. Does the balance validation skill account for that?**

A: You're right, and it does. TRES Finance returns the `amount` field in balance data as a string, not a number. The `tres-asset-balance-validation` skill in the TRES Finance plugin for Claude Code therefore tells Claude to always cast it with `float()` before doing arithmetic. The field comes from `balances` in the `internalAccount` query, shown here in shortened form:

```graphql
query {
  internalAccount {
    results {
      id
      balances {
        amount
      }
    }
  }
}
```

The cast has to happen before calculations such as `tres_fiat = tres_amount * price`, which the skill uses to value TRES amounts at DeBank's token price.